**Where should the cursor update sit in a paging loop that can be rate limited?**

*I'm writing my first paginated reader for the Claude Compliance API in Python. Right now the last line of every iteration moves to the next page, whatever came back.*

Move that update so it never runs after a 429 Too Many Requests. The cursor, your saved position in the results, has to stay where it is while you wait the number of seconds given in the `retry-after` header. Then you retry from that same position.

```python
if response.status_code == 429:
    time.sleep(int(response.headers["retry-after"]))
    continue  # cursor unchanged
```

Placing this check ahead of the cursor update keeps a rate-limited response from pushing the loop forward.